An online bookstore decides to rewrite its entire backlog of blurbs overnight and starts hundreds of workers at once. Within minutes the Claude API answers with HTTP 429, although the developer's arithmetic shows the job is below the organization's rate limits.

A 429 `rate_limit_error` has more than one cause. The Claude API returns it when an organization:

- hits a rate limit,
- reaches its usage tier's monthly spend cap, or
- reaches a spend limit on the Claude Code workspace.

A sharp increase in usage can also cause a 429 while the organization is still under its rate limits. These are called ramp limits, and they match the bookstore's jump from idle to full speed, so the developer should bring workers online in stages.

It is worth ruling out the spend cap too. That 429 has no `retry-after` header, keeps failing until access resumes, and can be recognized by its error code.